A developer on a marketing agency's content tool wants Claude to know twenty house workflows, one per client, and worries that merely making them all available will crowd out the conversation.

With Agent Skills on Claude Platform, each workflow becomes a Skill, a directory whose `SKILL.md` file opens with YAML frontmatter. The `name` and `description` in that frontmatter are the Skill's Level 1 metadata, the only part always loaded at startup. The cost is about 100 tokens per Skill, so twenty Skills come to roughly 2,000 tokens.

```yaml
---
name: pdf-processing
description: Extract text and tables from PDF files, fill forms, merge documents. Use when working with PDF files or when the user mentions PDFs, forms, or document extraction.
---
```

Frontmatter like this example goes into the system prompt. Until a client's Skill is triggered, those two fields are all of it that occupies context.